Some support teams routing tickets with Claude treat a low token count as crucial, which raises the question of how accuracy holds up when less context is sent. The way to find out is to supply different amounts of context and compare routing accuracy at each level. From only the title of a ticket plus a brief description, accuracy should reach 90 percent or more. The success criterion covering this test is prompt efficiency.